**I have to dig into a topic that would normally eat two days of reading and cross-checking. Isn't Claude only good for quick answers?**

Quick answers are not the limit. Claude has a feature called Research that conducts systematic, multi-source investigations, the kind that would take hours or days to do manually. Your two-day task fits that description well, since it calls for working methodically through many sources.

Choose Research when a question needs that kind of thorough investigation. Claude is designed as a collaborator and not a replacement, so bring your own expertise, context, and judgment when you frame the question and when you review what the investigation returns.